Thinking titles can stop arriving before Claude has finished reasoning. These beta status lines on the Claude Messages API say what Claude is working on, but a pause in them does not show that the request has stalled, and a client shouldn't treat it that way. An interface that needs to keep showing progress through such a gap can add an estimated token count to the same stream.